An event-ticketing company wants an agent that investigates failed payments. Some cases need one lookup, while others need a dozen tool calls across orders, refunds and seat inventory. The developer has started writing a classifier that guesses how much reasoning each case deserves.

Adaptive thinking makes that classifier unnecessary. In this mode Claude itself determines when to think and how much, reasoning more on complex queries and at higher `effort` levels. Anthropic recommends it for agentic work: multistep tool use, complex coding and long-horizon agent loops. The payments agent fits the first and third.

Turn it on in the Claude API request:

```text
thinking: {type: "adaptive"}
```

It is supported on Claude 4.6 and later models and on Claude Mythos Preview. An easier query may get a direct answer, though how often that happens differs from model to model.